# How to Build an Inspectable Receipt-Extraction Pipeline on the Claude API

Suppose an expense tool receives several photographed receipts per claim and must produce a table of dates, vendors, and totals. The team wants to see each stage's output while tuning the system.

**1. Decide whether to chain.** Prompt chaining means breaking one task into sequential API calls. Current Claude models, including Claude 4.6 and later models, work through most multistep reasoning internally with adaptive thinking and subagent orchestration, so chaining is not the default. It earns its place when you need to inspect intermediate outputs or enforce a specific pipeline structure. This team needs the first of those.

**2. Pick a model suited to the input.** Claude Opus 4.5 and Claude Opus 4.6 outperform previous Claude models on image processing and data extraction, and the advantage is most pronounced when several images are in context together, as they are in a multi-receipt claim.

**3. Let Claude zoom.** Give Claude a crop tool or an agent skill so that it can look closely at a relevant region, such as a small printed total. Image evaluations have shown consistent uplift with this technique. Anthropic's crop tool recipe is at https://platform.claude.com/cookbook/multimodal-crop-tool.

**4. Arrange the calls as self-correction.** This is the most common chaining pattern, and each step is its own API call:

- Call one drafts the table from the receipts.
- Call two reviews that draft against criteria, such as "every row has a date."
- Call three refines the table based on the review.

**5. Use the gaps between calls.** Log each draft, evaluate the review, or branch. A clean review, for example, can skip the refinement call.